Handing a review tool the credential for Safety Cases on Claude Platform also hands it general admin abilities, such as managing workspaces. What the credential does not provide is a view across organizations: even under a parent organization, it returns only the Safety Cases of the organization it belongs to. Both properties follow from the fact that the beta Safety Cases API, part of the Compliance API, uses an ordinary Console Admin API key for access.